Agent Skill files are opened according to the user's request. On a supported model such as `claude-opus-5`, "Extract the text from this PDF and summarize it" leads Claude to read `pdf-processing/SKILL.md` from the custom `pdf-processing` Skill and leave `FORMS.md` unread. "Fill out this PDF based on what you know about me" produces two reads:

```bash
cat /mnt/skills/pdf/SKILL.md
cat /mnt/skills/pdf/forms.md
```

The second follows a reference in the first.